Prophecy, the company behind the Prophecy DataGPT plugin for Claude, says that since 2017 it has built governed, code-backed data workflows for the world's largest enterprises. By its account, DataGPT takes that same engine and brings it into the AI tools that teams already use.